A developer at a furniture retailer is filling in an internal vendor list for the product-description writer he built. He reaches Claude through the company's Azure account and pays through the Azure Marketplace, so he wonders whether Anthropic belongs on the list at all and whose data terms he should link.

Anthropic does have a defined role in Claude in Microsoft Foundry: it acts as an independent processor for Microsoft. Customers who use Claude through Microsoft Foundry are subject to Anthropic's data use terms, published at https://www.anthropic.com/legal. Anthropic also provides its safety and data commitments to this use of Claude.

His entry can record that access comes through Microsoft Foundry, that Anthropic is an independent processor for Microsoft, and that the retailer's use of Claude is subject to Anthropic's data use terms.